"End users," in the context of Claude Platform user profiles, are the people outside your company who use your product or service. If they cannot direct or prompt the model, ask your Anthropic account team before you create any user profiles, the records that separate customers' Claude API requests. The account team also handles the cases where Anthropic hasn't told you that your platform needs profiles or where you are unsure about part of your product. Without an account team, ask Anthropic support.